"How Do You Use Personal Data in Model Training?" is the Anthropic Privacy Center article that explains how personal data figures in the training of Claude models for people on consumer products. Its scope is Anthropic's consumer offerings, such as Claude Free, Claude Pro and Claude Max, and it extends to Claude Code whenever an account on one of those plans uses it. Commercial products, such as Claude for Work and the Anthropic API, fall outside its scope and have a separate article of their own.